**Mixing project tags with chat and session tags shortens the range**

Several project tags alone, with no other dimension, can be grouped over 31 days with daily buckets. Add a chat and session tag and the longest range drops to 3 days, since Claude Platform's Usage and Cost Analytics API (beta, `analytics-usage-cost-2026-08-24`) applies the other-dimension limits whenever `tags.claude_apps[<key>]` is grouped with another tag of any kind:

```text
group_by[]=tags.claude_project[cost_code]&group_by[]=tags.claude_apps[cost_code]
```

That example uses two of the five permitted tags and none of the five `group_by` dimensions.